Android's standard sharing system and intent system are the means by which Claude for Android connects to other apps on the device. These are the same secure methods that all Android apps use. Connecting Claude to Android apps is supported on all Claude plans, although individual features have limits: Team and Enterprise members can't use the location tool at this time, and Health Connect is a beta on Pro, Max, and Ultra plans only.